**Code review: collecting pending Connector Requests in bash**

The script under review reads Connector Requests (members' grouped requests for one connector in claude.ai's connector directory) from the Claude API's Connectors API. That API is a beta for Claude Enterprise organizations only, and is unavailable to Claude Platform (Claude Console) organizations or those with HIPAA readiness enabled.

```bash
curl -G https://api.anthropic.com/v1/organizations/connector_requests \
    --data-urlencode 'status[]=pending' \
    --data-urlencode 'limit=500' \
    -H 'anthropic-version: 2026-10-21' \
    -H 'anthropic-beta: ce-connectors-2026-09-16' \
    -H "Authorization: Bearer $ANTHROPIC_API_KEY" | jq -r '.data[].id'
```

**`limit=500` is out of range.** The maximum is 100, the minimum 1 and the default 20. Set 100 and loop, sending each response's `next_page` as `page` until it is null.

**`.data[].id` reads a field that is not there.** A Connector Request has no ID of its own, and there is one per requested directory connector. Use `.data[].directory_connector.id`.

**The filter is fine.** `status[]` takes `approved`, `denied` or `pending`, and leaving it out returns all statuses. To narrow further, add `actor_ids[]` (user IDs prefixed `user_`) or `directory_connector_ids[]` (prefixed `mcpd_`), each holding at most 100 values. The filters combine.

**The loop will not see a snapshot.** Filters apply again on every page. A request decided while the script pages through `status[]=pending` drops out of later pages, and one that a member asks for again mid-run can show up twice or be skipped. Deduplicating on `directory_connector.id` handles the repeats.

**Fresh changes can lag.** A recent decision or block change, made through this API or in claude.ai, may not appear in reads immediately, so the script should not report an error when a just-decided item still shows as pending.